Which call makes a workspace use a customer-managed encryption key (CMEK)? In the Claude Admin API it is an ordinary workspace update, so the Python code needs two values: the ID of the workspace and the ID of the external key, which begins with `ekey_`. The method that takes both is `client.beta.organization.workspaces.update`, with the key supplied as `external_key_id`.

```python
workspace_id = "<workspace-id>"
key_id = "ekey_..."
client.beta.organization.workspaces.update(workspace_id, external_key_id=key_id)
```